**I'll be away over the holidays. Can I hand my Claude limit reset to a teammate or get its value back? And is the January end date guaranteed?**

No to all of it. The Holiday 2026 usage promotion, including its one-time limit reset, can't be transferred to someone else and has no cash value. Anthropic may also remove it for fraud, abuse or a violation of its terms. The scheduled end is January 3, 2027 at 4pm PT, but that date isn't guaranteed, because Anthropic may end or change the offer early. If that happens, Anthropic will tell you in the Claude app.